"Read and Write Apple Notes" and Web Search play different roles when Claude creates an exercise routine in Apple Notes. The first, a desktop extension of the Claude desktop app on a Mac, is required, because it lets Claude save the routine to the Notes app. Web Search is optional. Turning it on lets Claude browse online for recent information, such as current exercise guidance and physical therapy best practices. That research does not replace medical advice.